Granting `write:plugins` to an Enterprise Admin API key unlocks these write operations in the Plugins API for Claude Enterprise organizations:

- creating a plugin
- creating a version of a plugin
- changing the served version, meaning the one members receive
- deleting a plugin
- setting and removing installation settings, which determine who can use an organization-owned plugin
- setting a marketplace's default installation setting

Marketplace validation comes with the scope as well. Reading does not, so a key limited to `write:plugins` cannot list plugins or view version history.